`stop_details` is a structured object on a message in the Anthropic Ruby SDK that describes a refusal. The Claude API response includes it when the message's `stop_reason` is `:refusal`, a Ruby symbol. It has a `category` and an `explanation`. The usual pattern tests both the stop reason and the presence of `stop_details` before reading either field.

```ruby
if message.stop_reason == :refusal && message.stop_details
  puts "Category: #{message.stop_details.category}"
  puts "Explanation: #{message.stop_details.explanation}"
end
```